**Q: I pasted in Anthropic's suggested system prompt to make my model use the advisor more. Done, right?**

Not until you measure. With the advisor tool (beta), the number to track is the consult rate: how often the executor, the model running your task, actually calls the stronger advisor model. Record it on your own tasks before adding a prompt that asks for consultations, then record it again afterward.

The second measurement matters because the prompt may change little. On 20 SWE-bench Pro problems, the suggested prompt made no clear difference for Claude Sonnet 5.5. A low rate isn't free either, since the tool's definition adds about 1,000 prompt tokens to each request even when no consultation occurs.